Scope times severity gives a fast estimate of the damage a misaligned AI agent could cause. Access for a bad actor or alignment incident might cover a single file or an entire organization, and the outcome might range from an anomaly or annoyance to a data exposure or a true incident. Anthropic's four-question agent risk framework calls this blast radius. A companion check looks at whether agent activity is distinguishable from user activity and reaches the SIEM, the security event monitoring system. Deputy CISO Jason Clinton labels that one observability.